A clean slice, in preserved-thinking testing on the Claude API, is a set of captured conversations that replayed thinking on most turns and had no thinking blocks dropped. Both conditions are required. On models with preserved thinking, such as Claude Haiku 5.5, blocks are dropped or rejected when earlier history was edited, so this result means the harness needs no changes for preserved thinking. It counts as a successful outcome and should be reported plainly.